**`conversation_id` across the Anthropic SDKs**

`conversation_id` goes by `conversationId` in TypeScript, Java and PHP, `ConversationId` in C#, `option.WithOpenTelemetryConversationID()` in Go and `.conversation_id()` in Rust. This OpenTelemetry option of the Anthropic SDK ties several calls together as one conversation: the SDK writes the value to `gen_ai.conversation.id`. It has no default. Both content modes, the default `metadata_only` and `content` (which adds prompts and responses to spans), export the ID, so it must hold no personal data or secrets.